A data engineer at a logistics firm runs Claude Code through Amazon Bedrock. She wants a weekly cleanup job to keep running with her laptop closed, follows a colleague's tip, and the terminal rejects the command.

The command is `/schedule`, which creates and manages cloud scheduled tasks, a Claude Code feature in research preview that runs a saved prompt automatically in the cloud. It requires a claude.ai subscription login. It is unavailable when the session authenticates with:

* a Console API key
* an Anthropic profile or federation credential
* a cloud provider such as Amazon Bedrock, Google Cloud's Agent Platform or Microsoft Foundry

Whenever one of the command's requirements isn't met, submitting it shows `Unknown command: /schedule` or a message explaining why it is unavailable. Her Bedrock authentication is the cause here. She needs a claude.ai subscription login; scheduled tasks come with Pro, Max, Ultra, Team and Enterprise plans.